**Q: What are the bracketed labels like `[Federal Register]` next to citations in the regulatory-legal gap report? They clutter it up and I'd love for them to be dropped.**

Those are source tags, and the gap-surfacer skill in Anthropic's claude-for-legal repository says to keep them: "Never strip the tags when surfacing gaps." They are carried forward from the upstream skills and show where each citation originated. `[Federal Register]` and `[web search — verify]` are two examples. The tags also tell you what to check first. A citation with a `verify` tag carries higher fabrication risk, so it should be confirmed ahead of the others. None of the tracker's citations have been checked against a primary source, whatever their tag.